RAINN, the Rape, Abuse & Incest National Network, will not replace its victim services staff with AI, CTO William Bondurant said. It will instead use AI to get a person to a human being "quicker, faster, and better." Bondurant told Anthropic that the hotline has been around for 32 years and has worked because a trained person answers. In his words, "The role of the technology is to clear the path between the survivor and that human being."